**Question:** Setup passed on our Claude Enterprise MCP tunnel. Can the Owner go revoke the old CA now?

**Answer:** Not yet. When you replace a certificate authority (CA) that setup created, the next step is **Serve the new certificate**, and it begins by checking that the stored CA signed the stored server certificate. On Docker Compose, from the deployment directory, the check is:

```bash
sudo openssl verify -no-CApath -no-CAstore -CAfile data/ca.crt data/tls.crt
```

On Helm, the check verifies `tls.crt` against `ca.crt` from the `mcp-tunnel` Secret. Continue only if it prints `OK`. With any other result, revoke nothing. Revoking comes last, after the fingerprint has changed and a test tool call passes, because requests fail immediately on any install that still uses a revoked CA.